Labeled and tainted nodes are only half of sandbox placement in self-hosted Claude Managed Agents on Kubernetes. The RuntimeClass for the standard `runc` container runtime supplies the other half, a node selector for the label and a toleration for the taint:

```yaml
apiVersion: node.k8s.io/v1
kind: RuntimeClass
metadata:
  name: runc
handler: runc
scheduling:
  nodeSelector:
    cma.anthropic.com/sandbox-node: "true"
  tolerations:
    - key: cma.anthropic.com/sandbox-node
      operator: Equal
      value: "true"
      effect: NoSchedule
```

Trimming the `scheduling` block lets sandboxes run beside other workloads, so it stays. Save the definition as `runc.yaml`, then run `kubectl apply -f runc.yaml`.